`/client-comms-log`, a skill in the legal-clinic plugin that Anthropic publishes in anthropics/claude-for-legal, states four reasons why a law school clinic should keep a log of its client communications. The first is malpractice defense, the second continuity at handoff between students, the third supervision visibility, and the fourth file retention. The skill presents these together as the purpose of the per-case log it maintains.